**Q: We have an app built on the OpenAI Agents SDK and want to try moving it to Claude. Is there a worked example, or are we figuring out the mapping ourselves?**

There is a worked example. Recipe 04 of the Claude Agent SDK cookbook in anthropics/claude-cookbooks is called "Migrating from the OpenAI Agents SDK", and its notebook is `04_migrating_from_openai_agents_sdk.ipynb`. It takes a single expense-approval agent and ports it to the Claude Agent SDK while both SDKs run live. Along the way it maps the OpenAI primitives `@function_tool`, guardrails and `Runner.run` to their Claude equivalents. The single-agent port covers custom tools, input/output guardrails, multi-turn sessions and durable resume.